A log scrubber or proxy rule that looks only for `oat01-` is out of date for Claude Code's self-hosted runner. Since the 2.1.332 release on November 25, 2026, a token's prefix may end in either `oat01-` or `oat02-`. Operators were told to update such matches and to mask the entire value. The token in question is the runner's `CLAUDE_CODE_OAUTH_TOKEN`.